**A custom tool event arrived marked `deny`. Should my Java handler at least send back an error result so the Claude Managed Agents session knows?**

No. A call evaluated as `deny` is never run and never answered, so don't execute the tool and don't send a result for it. The value to read is the event's `evaluated_permission`, and you read it before doing anything else with an `agent.custom_tool_use` event, the event through which the agent calls a custom tool that your client runs. When the value is `ask`, the call needs a confirmation first, and the tool runs only after that. Put this check at the top of your handler, ahead of the tool code and ahead of any `BetaManagedAgentsUserCustomToolResultEventParams` you send through `client.beta().sessions().events().send`.